**Auto-fix replies on GitHub and comment-triggered automation**

Claude Code auto-fix may reply to GitHub review comment threads as part of resolving them. The replies are posted with your GitHub account and show your username, though each is labeled as coming from Claude Code. Such a reply can trigger comment-driven workflows, including Atlantis, Terraform Cloud, or custom GitHub Actions that run on `issue_comment` events. Review the repository's automation before enabling auto-fix, and consider disabling it wherever a PR comment can deploy infrastructure or run privileged operations.